The usage dashboard for an aircraft-manual Q&A tool looks broken. Each Claude API request includes a 200k-token manual, yet the log records 50 input tokens. The developer wonders whether the manual is being dropped.

It is not. The tool uses prompt caching for the manual, and the `input_tokens` field covers only the tokens that come after the last cache breakpoint. With a 200k-token cached document and a 50-token question, the API reports `input_tokens: 50` while the full input is 200,050 tokens.

To show the true size, the dashboard has to add three fields:

```text
total_input_tokens = cache_read_input_tokens + cache_creation_input_tokens + input_tokens
```

Here `cache_read_input_tokens` is what was read from the cache, and `cache_creation_input_tokens` is what is being written to it. Whenever content is cached, `input_tokens` is typically far below the total.